Automatic and manual controls in claude.ai Security posture behave differently when no attestation (a person's recorded statement about the control) is in effect. An automatic control, such as `sso_enabled`, takes its result from the automatic check of its current value against the recommended value. A manual control, such as `oauth_conditional_access`, covers a setting that Anthropic cannot read, so it has no check to rely on. Its result is Not attested, which has the identifier `not_attested`.